**We're looking at the Epiq Access plugin for Claude. I'd assumed it only lets you look at work requests and that approving them is off the table. Is that so?**

No, approval is covered. The Claude marketplace listing for Epiq Access says users can view, approve and reject requests, and its example is "Approve request 12345."

The listing names two other work request uses as well. An individual can track the requests they submitted by saying "Show me my open work requests." Someone following a group's activity can monitor requests across projects with "Show my team's work requests." Taken together, the plugin is presented as handling personal tracking, team monitoring and approve-or-reject decisions through natural language.